# Agent Sandbox API versions on GKE and the `cma-sandboxes` chart

Self-hosted Claude Managed Agents sandboxes on GKE depend on the Agent Sandbox add-on, whose API exists in two versions. Which ones a cluster serves follows from its GKE version:

| GKE version | Agent Sandbox API served |
|---|---|
| 1.35 | `v1alpha1` alone |
| from 1.36.3-gke.1767000 | `v1alpha1` and `v1beta1` |
| from 1.37.2-gke.1325000 | `v1alpha1` is removed |

A running cluster answers the question directly:

```sh
kubectl api-versions | grep agents.x-k8s.io
```

Every Helm release of the `cma-sandboxes` chart has to be on `v1beta1` before its cluster arrives at 1.37.2-gke.1325000. Two components adopt the new version at different moments. The chart switches during a `helm install` or `helm upgrade`, provided the cluster serves `v1beta1`. The dispatcher, which runs as the `cma-dispatcher` Deployment, switches when it starts. An operator who wants to pick the moment sets `gke.sandboxAPIVersion: v1alpha1` and runs `helm upgrade` before both versions are served, and removes the setting in the first migration step.

Release 0.1.0 knows only `v1alpha1`. Under a newer chart on GKE, its dispatcher image stops unless `gke.sandboxAPIVersion` is `v1alpha1`. A settings file that pins image digests or sets `image.tag` therefore needs those values moved within the same `helm upgrade` that brings in the newer chart.

The period with both versions carries a risk of its own. Google warns that an upgrade to 1.36.3-gke.1767000 or later can stop sandboxes that have not yet moved to `v1beta1`. Operators should start that cluster upgrade themselves while few sessions are running, and begin the migration as soon as the command above lists both versions.